**Workload authorization grants and the credential they replace**

Workload authorization grants (beta) let a self-hosted Claude Managed Agents server obtain an agent's OAuth token in place of one that you supply. If a new `wag` vault credential takes over from an earlier credential for the same MCP server, two cleanup actions follow. Once nothing uses the earlier secret, revoke it at the place that issued it. Also delete its vault credential; archiving is not equivalent, as it can leave the secret stored.